**`CLIJSONDecodeError` from an oversized message (Python Agent SDK)**

One cause of `CLIJSONDecodeError` in the Python Agent SDK is a single message from the Claude Code CLI that exceeds the accepted length. Out of the box, that length is 1,048,576, counted in characters. The ceiling is controlled by `max_buffer_size` in `ClaudeAgentOptions`: leaving it at `None` keeps the standard figure, and an integer replaces it.

```python
from claude_agent_sdk import ClaudeAgentOptions

options = ClaudeAgentOptions(max_buffer_size=4 * 1_048_576)
```